`paramutil.ToOpt` is the helper that a hand-written `ToParam` in the Anthropic SDK for Go should use when setting an optional scalar field, meaning one of type `param.Opt[T]`:

```go
paramutil.ToOpt(r.X, r.JSON.X)
```

According to the review rules in `REVIEW.md` of anthropics/anthropic-sdk-go, this call keeps absent and `null` apart from zero, and a hand-written `ToParam` that sets such a field without it is reported as Important. The same rules flag a type switch on `AsAny()` that only reads a field the union itself already carries.